Setup for async tools in Claude Managed Agents (beta, header `managed-agents-2026-04-01`) runs in three steps. First, `client.beta.agents.create` in the Python SDK builds an agent that has the custom tool, and the returned `agent.id` begins with `agent_`. Second, a session is created for that agent with async tools turned on, and its ID begins with `sesn_`. Third, the client passes the session ID to the calls that send and stream events.

```python
from anthropic import Anthropic

client = Anthropic()

session_id = "sesn_..."

client.beta.sessions.events.send(
    session_id,
    events=[{"type": "user.message", "content": [{"type": "text", "text": "Deploy main to staging."}]}],
)
```